Chloe joined a team whose repository enables a Claude Code plugin for everyone. She doesn't want it, but she worries that removing it will change things for her colleagues. She also set up by hand a server connection that another plugin provides too.

Claude Code 2.1.71 handled both cases. For project-scoped plugins, `/plugin uninstall` now disables the plugin in `.claude/settings.local.json` instead of modifying `.claude/settings.json`, so the change doesn't affect teammates.

Her second concern involves MCP servers, which supply tools to a session. From 2.1.71, a plugin-provided MCP server that duplicates a manually configured one, meaning the same command or URL, is skipped. This prevents duplicate connections and duplicate tool sets. Chloe's hand-configured server is the one that stays, and she can see the suppression listed in the `/plugin` menu.